**Seeing for yourself where an agent's tools run**

To verify firsthand that an agent's tool calls execute inside a sandbox container on your own hardware, you need a server, a database for it, and something that runs sessions. One Docker host can supply all of it: a server, PostgreSQL, and workers that give every session a separate container. You talk to the agent in a terminal, check where its tools ran, and optionally view the session in the server's console. That development-only exercise is the Docker Compose quickstart for self-hosted Claude Managed Agents.